**Q: I'm new to this and prepping my laptop to set us up as an EFS platform on Google Cloud. What should I install? We also run VPC Service Controls, if that matters.**

It matters. If you use VPC Service Controls or domain-restricted sharing, talk to your Anthropic account team before starting the Enterprise Frontier Safeguards (EFS) setup.

A platform, meaning a company serving Claude to its own customers, needs four tools for EFS (beta) on Claude models on Google Cloud (Google managed):

- the gcloud CLI
- the `ant` CLI
- `jq`
- Terraform 1.9 or later

The gcloud CLI has to be signed in:

```bash
gcloud auth login
```

If your Terraform version is older than 1.9, upgrade it first.